**Reviewing Go code for a Claude Managed Agents agent, and the `Tools` nesting loses me. How do the layers fit together?**

Read it from the outside in. `Tools` is a slice of `anthropic.BetaAgentNewParamsToolUnion`. One element sets the `OfAgentToolset20260401` variant, which points to an `anthropic.BetaManagedAgentsAgentToolset20260401Params`. That struct has two levels: `DefaultConfig` carries defaults such as the permission policy, and `Configs` carries settings for individual tools.

```go
Tools: []anthropic.BetaAgentNewParamsToolUnion{{
    OfAgentToolset20260401: &anthropic.BetaManagedAgentsAgentToolset20260401Params{
        DefaultConfig: anthropic.BetaManagedAgentsAgentToolsetDefaultConfigParams{
            PermissionPolicy: anthropic.BetaManagedAgentsAgentToolsetDefaultConfigParamsPermissionPolicyUnion{
                OfAuto: &anthropic.BetaManagedAgentsAutoPolicyParam{},
            },
        },
        Configs: []anthropic.BetaManagedAgentsAgentToolConfigParamsUnion{
            {OfWebSearch: &anthropic.BetaManagedAgentsWebSearchToolConfigParams{Enabled: anthropic.Bool(false)}},
            {OfWebFetch: &anthropic.BetaManagedAgentsWebFetchToolConfigParams{Enabled: anthropic.Bool(false)}},
        },
    },
}},
```

The `auto` policy shown here needs Go SDK 1.72.0 or later and lets a tool call pause for approval; an unattended run should answer `deny`.